**Planning model upgrades for an app that runs through Google Cloud**

One schedule covers both routes to Claude. An app on Claude Models on Google Cloud (Anthropic managed) plans around the Claude API's lifecycle dates and names models with the Claude API's IDs, because the offering defines neither on its own. Among the models it offers, one carries a deprecated label and deserves attention in such a plan: `claude-opus-4-5-20251101`, which is Claude Opus 4.5.